An organization building on the Claude API may want to know when a person at Anthropic has looked at its prompts or responses. Claude Platform can supply that information as an audit trail read through the Compliance API. The trail concerns human access by Anthropic personnel, for the content and products that are in scope. The feature that produces this trail for eligible customers is called Access Transparency.